Say alert emails should link to `https://cma.example.com`, go out through `smtp.example.com` with the sign-in name `mailer`, come from `cma-server@example.com` and land at `alerts@example.com`. On self-hosted Claude Managed Agents, these lines in the settings file express that:

```yaml
mail:
  host: smtp.example.com
  from: cma-server@example.com
  recipients:
    - alerts@example.com
  username: mailer
console:
  url: https://cma.example.com
```

Look for an existing `console` section before adding these lines. A second one stops the server from starting, so the link address, `console.url`, has to join the section that is already there.